**Q: My company uses Claude on a Team plan. Where do I find the plugins our admins share, and can I tweak one for myself?**

Open Customize > Plugins and look at the Discover tab, where members of Team and Enterprise organizations browse available plugins. What you need to do depends on how each plugin was set. Anything marked "Installed by default" or "Required" is already in your list automatically. Plugins set to "Available to install" appear on Discover, and you add those yourself. As for tweaking, the answer is no: members can't edit organization-managed plugins. That restriction prevents conflicting changes to tooling that the organization shares.